A trial manager discovers that two members of his team are working from different copies of the study plan. An approved copy also needs a change, and he wants a clear record of it.

The clinical trial protocol template in the clinical-trial-protocol skill of Anthropic's anthropics/healthcare repository addresses this under version control. It says that version control is important to track protocol development, revisions and amendments, and necessary to ensure that all staff conducting the study use the correct version.

The template gives two practices. With each revision, the version number and date located in the footer of each page should be updated. When changes are made to an approved and "final" protocol, the protocol amendment history should be maintained, and the template points to Section 10.4 for it. The manager updates the footers and records the change in that history.